Responsible AI use, according to the Claude Academy course AI Fluency for K-12 Educators, is more than following rules. It takes pedagogical judgment, because educators will run into gray areas that policy doesn't cover, and ethical judgment, because policy gives no clear answer in those cases. For this reason the course's ethics lesson has educators name the concerns that matter most to them and turn those concerns into commitments they can keep.